A TypeScript project that calls Claude in Microsoft Foundry needs a Foundry-specific npm package, while a Python project gets Foundry support from Anthropic's standard pip package. Authenticating with Microsoft Entra ID adds the Azure Identity library in either language, named `@azure/identity` on npm and `azure-identity` on pip.

```bash
# TypeScript
npm install @anthropic-ai/foundry-sdk
npm install @azure/identity   # Entra ID authentication

# Python
pip install -U "anthropic"
pip install azure-identity    # Entra ID authentication
```